An automation engineer at a publishing house wants to notice when someone reshuffles which team's Claude Code settings take priority. Her workaround joins the group IDs together, hashes them, and compares the hash each morning. She also plans to submit a new ordering later.

The Claude API already supplies a value for both jobs. The Get Claude Code Managed Settings Configuration endpoint, `GET /v1/organizations/claude_code/managed_settings/configuration`, returns `rbac_group_order_version` alongside `rbac_group_order`, the list of role-based access control (RBAC) Group IDs by precedence. The version is a string that changes whenever the order does, so a value different from yesterday's can stand in for her hash. It is opaque, so she stores and compares it without parsing it. When she submits a new order, she sends this version back with it.

The Claude Code Managed Settings API is in beta, available to Claude Enterprise organizations only, and this request must include `anthropic-beta: ce-claude-code-managed-settings-2026-10-06`.